**Where do downloads get reported in Claude's browser tool, and are those fields safe since the API quotes them?**

They go in `state_changes`, the field of the `browser_state` block that lists a call's side effects. In the Claude API's browser use tool (`browser_toolset_20260801`), the API renders those download entries into text for Claude. Three values in an entry end up in that text: `url`, `path`, and `error`. The API quotes and escapes them just as it does tab titles, where it escapes double quotes and backslashes. That handling doesn't make the values trustworthy. Treat all three as untrusted content, in the same class as the titles and URLs that a page supplies for its tab.